**Q: Can I get a token estimate for thinking while a response is still streaming in PHP?**

Yes, through a beta. Version 0.24.0 of the Anthropic PHP SDK (2026-05-21) added support for the `thinking-token-count` beta, which provides estimated tokens in thinking block deltas when streaming. The numbers are estimates, and they appear in the incremental updates to a thinking block during a streamed response.

A week later, version 0.25.0 (2026-05-28) added another token-related field, `usage.output_tokens_details`. The same release added mid-conversation system blocks and support for the `claude-opus-4-8` model.